**My Claude API app needs more than one tool call to answer a question, say a flight lookup and a hotel lookup. If I add adaptive thinking, can I keep only the tool results and drop the thinking blocks when I send the next request?**

Several tool calls are fine: adaptive thinking on the Claude API can be combined with one tool call or with several. Dropping the thinking blocks is the part to change. Thinking blocks hold Claude's reasoning, and an application that uses adaptive thinking with tools needs to pass them back correctly. Treat them as something your tool loop must return along with the rest of the exchange. The Claude cookbook recipe "Use thinking with tools" demonstrates the combination and the correct handling of thinking blocks.